The On-Call Kit's fictional web-shop example, in Anthropic's oncall-kit repository, closes by stating its point: nothing in the run required writing a playbook from scratch. The made-up team's 41 incidents already contained the playbooks. According to the example, the kit's job was "extraction, review, and gating" of what that incident history held.